Anthropic's invention-intake skill, in the ip-legal plugin of the claude-for-legal repository, has its strategic-value screen sort inventions into core and peripheral technology. Core technology is part of the product's differentiation and is worth more; peripheral technology is incidental to a side feature. The same screen looks up whether the technology area appears on the company's list of tech areas of interest in the practice profile, the plugin's record of the company's practice. If the area is missing from that list, the result is often a decline regardless of doctrine.